**In my recipe finder, users type things like "quick dinner with fish". Does that string get embedded the same way as the recipes in Voyage AI?**

The method is the same, but the `input_type` differs. For retrieval, the recipes are the texts being searched, so they take `input_type="document"`. What the user types is the search question, so it takes `input_type="query"`. With the `voyageai` Python package:

```python
import voyageai

vo = voyageai.Client()
recipes = ["Baked salmon with olive oil.", "Slow-cooked bean stew."]
query = "quick dinner with fish"

doc_embds = vo.embed(recipes, model="voyage-4", input_type="document").embeddings
query_embd = vo.embed([query], model="voyage-4", input_type="query").embeddings[0]
```

Notice the shape of the last line. The single query goes in as a one-item list, `[query]`, and `.embeddings[0]` pulls out its one vector.